**Who at Slack called Anthropic "instrumental"**

Quality and high performance are the traits of Claude models that one Slack executive credited with empowering Slack to build AI-driven solutions that make a difference for its customers. The same executive described Anthropic as "instrumental" while Slack built its AI solution. These remarks, published in Anthropic's Slack case study, come from Ananya Helmich, Slack's VP of Software Engineering.